A publisher of crossword apps ran its first experiment in the organization's default workspace. Now the developer wants the tunnel to the puzzle-archive MCP server to live in a newer workspace made for the mobile team, and asks whether the existing identity rule is sufficient.

One more step applies. For MCP tunnels on Claude Platform (research preview, access by request), the Tunnels API authorizes against the workspace memberships of the service account attached to the Workload Identity Federation rule. When the tunnel is in any workspace other than the organization's default, that service account has to be added to the workspace. With membership in place, the developer also sets `api.wif.workspaceId` to the `wrkspc_...` ID in the `values.yaml` of the Anthropic Helm chart.